One tenant must not be able to cancel another tenant's MCP (Model Context Protocol) webhook subscription or rotate its signing secret by guessing the callback URL, event name and arguments. SEP-3415, the Events extension (created 2026-10-05), prevents this by allowing webhook mode only for authenticated callers and making the caller part of what identifies a subscription. Knowing the server-derived `id` confers no rights either, since it exists for routing. The element of the subscription identity that carries this protection is `principal`.